**Q: I thought options like strict mode, deferred loading and cache control couldn't be set on built-in tools such as computer use or memory. Am I wrong?**

They can be set. In the Claude API beta Messages endpoint (POST `/v1/messages`), the tool definitions `computer_20241022`, `computer_20250124` and `memory_20250818` each accept four optional fields:

- `cache_control`: an ephemeral cache control object (`BetaCacheControlEphemeral`) or null
- `defer_loading`: a boolean
- `input_examples`: an array of maps
- `strict`: a boolean

None of the four is required, so a definition can include any of them or none. Here is the memory tool with both booleans set:

```json
{
  "type": "memory_20250818",
  "name": "memory",
  "defer_loading": true,
  "strict": true
}
```

The two computer use versions still need `display_width_px` and `display_height_px` alongside these options.